**Fork subagents outside the terminal**

Mei writes an internal research assistant on the Agent SDK. After moving to Claude Code 2.1.302, she notices a kind of subagent available there that she had previously seen only in terminal sessions. She wants to know why it appeared and how to switch it off.

These are fork subagents, identified by `subagent_type: "fork"`. They were already on by default in the terminal. Claude Code 2.1.302 turned them on by default in four more places: `claude -p`, the Agent SDK, the desktop app and VS Code.

To turn them off, Mei sets an environment variable to zero:

```bash
export CLAUDE_CODE_FORK_SUBAGENT=0
```

One mode is an exception to the new default. `claude mcp serve` never offers fork subagents, so a colleague who runs Claude Code that way has nothing to disable.